**Our firm has its own house style and data vendors. Are we stuck with the defaults in Claude's financial services plugins?**

No, Anthropic designed these open-source plugins as starting points for a firm to adapt. You have two routes: ask Claude to customize a plugin for your firm, or edit the plugin files in your own copy of the GitHub repository.

For house style, add your firm's terminology, processes, and formatting standards to the skill files. For vendors, swap or add MCP connectors, the links to data providers, so that they point at the providers you use. You can also adjust the workflow instructions to reflect how your team does analysis. If Claude makes the changes, it shows the result as a file card, and selecting **Save plugin** adds it to your account.